Sofia asks Claude Code to check whether her bakery's online menu loads properly, and a prompt titled "Claude wants to use your browser" appears. She is on a borrowed laptop and unsure what each answer commits her to.

Claude Code shows this install prompt when Claude needs the browser for a task and Claude Code doesn't detect the Claude in Chrome extension, which provides its browser automation. There are three choices. "Install extension" opens the extension's install page and starts a guided setup. "Not now" continues the task without browser tools, and Claude Code can ask again in a later session. "Don't ask again" stops the install prompt in future sessions. Since Sofia only wants to skip it today, "Not now" fits. She can later add the extension and run `claude --chrome`.